In the ticket-triage skill of Anthropic's customer-support plugin, the routing rules define Security and Billing/Finance as specialist destinations. Security handles data access concerns, vulnerability reports and compliance questions. Billing/Finance handles refund requests, contract disputes and complex billing adjustments. Not every billing ticket goes to Billing/Finance, however: ordinary billing inquiries are routed to Tier 1, the frontline support queue.